To see what a brand-new customer experiences, a developer of a poster-printing shop grabs his everyday laptop session, where he is logged in to the shop and uses the company's Enterprise seat in Claude.

That setup falls short for testing sign-up from your connector, the Signing in with Claude beta feature behind the **Continue with Claude** dialog box. The test on the connector's claude.ai test page requires three things together:

- A Claude account that can add connectors, ideally on a Free, Pro, Max or Ultra plan. A Team or Enterprise plan might block the test or add the connector for the whole organization.
- An email address on that Claude account that has no account in the shop yet, so the test creates a new one.
- A browser that isn't logged in to the shop.